A candle maker named Tunde is opening his first shop. He has sketches for a sign over the door, boxes for his jars, shirts for himself and his sister, and some promotional material. He has no design training and hopes one company can cover all of it.

The VistaPrint plugin's page in the Claude marketplace speaks to this situation. In that listing, VistaPrint says it helps small businesses transform their ideas into custom printed products. It names two means of doing so: easy-to-use digital tools and expert design support. The range it claims runs "from custom t-shirts and storefront signs to premium packaging and marketing materials," which takes in each thing on Tunde's list.

These are VistaPrint's own descriptions of its service. Tunde can add the plugin with the "Add to Claude" button at claude.com/marketplace/plugins/vistaprint.